**Q: I remember plan-zoom-product pointing to some other file for checking which tools are hooked up. Was it CONNECTORS.md? And does it link to any sibling skills?**

Yes, it is CONNECTORS.md. The plan-zoom-product skill, which helps choose a Zoom product or interface to build on, belongs to the partner-built Zoom plugin for Claude in the anthropics/knowledge-work-plugins repository. A note near the top of its `SKILL.md` file sends the reader to CONNECTORS.md in two situations: on seeing unfamiliar placeholders, or when needing to check which tools are connected.

The skill also lists three related skills: start, choose-zoom-approach and design-mcp-workflow. The plugin's README describes the first of these, `/start`, as a way to begin with a Zoom app idea and get routed to the right product and build path.